A gateway token issued in one user's name suits only the session that asked for it, and a self-hosted Claude Managed Agents server confines tokens that way by default. With the `oauth_exchange` supplier, the HTTP callback that returns your signed assertion controls the sharing through the `reuse` field of its reply. The default value is `session`:

```json
{ "assertion": "<signed JWT>", "reuse": "session" }
```

Switching to `deployment` makes sessions share the token. Reserve that value for a token that identifies your organization without naming any person.